The reference custom tool loop, the async Python client pattern for Claude Managed Agents, treats the first processed `user.tool_confirmation` for a call as the decision, whoever sent it. Another client can therefore approve the call, and so can an earlier run of the same process. An allow ends an approval prompt that is still open. A confirmation for a call has this shape:

```python
{
    "type": "user.tool_confirmation",
    "tool_use_id": call.id,
    "result": "allow" if approved else "deny",
}
```